The manual loop is the way tool use works in the Claude Rust SDK, because that SDK doesn't have a tool runner. In a manual loop, the application handles tool calls, tool results and conversation management itself. Modifying a result before Claude receives it, for instance by adding `cache_control` for prompt caching, also happens in that hand-written loop. The beta tool runner that automates these steps is available in the Python, TypeScript, C#, Go, Java, PHP and Ruby SDKs.